Raw streaming from a Zoom meeting without first asking the host for permission takes three steps in the Windows guide of the Zoom plugin for Claude. The OAuth app asks for a live streaming scope, `Meeting_token:read:live_streaming` for a user or `Meeting_token:read:admin:live_streaming` for an admin. It next calls `GET /meetings/{meetingId}/jointoken/live_streaming`. Finally it supplies the resulting OAuth app privilege token to the Meeting SDK through the join parameter named `app_privilege_token`.